Relinking a customer in Claude Platform Linked billing (beta) gives your app a new set of OAuth tokens, and it is required in these cases:

* You lost the customer's refresh token.
* A used refresh token was sent again more than 30 seconds after its first use, which ends the customer's connection.
* The refresh token is close to expiring. It lasts at most 1 year from the code exchange, so relink before then.

A leaked token adds a step: unlink the customer first, and link them again afterward.